The root-cause-capa skill in the Claude for Manufacturing plugin sets an extra requirement for D7, the "Prevent recurrence" step of an 8D (eight-discipline) report. It applies where the recurrence check has found a prior CAPA (corrective and preventive action) that failed. In that case the skill tells Claude that "D7 must address why the earlier fix did not hold". Simply restating the earlier fix does not meet the instruction, so the D7 entry has to deal with the reason for the previous failure.